A procurement manager is about to sign with a new supplier and has to decide whether to go ahead. He isn't sure which checks fit that decision or what order they need to be requested in.

The verify component of the Middesk plugin for Claude is built for this. According to the plugin's listing in the Claude marketplace, verify runs a Middesk verification end to end, in four steps. First it works out which checks the decision calls for. Next it creates the business in Middesk or finds it if it is already there. It then places the orders in the right sequence. Last, it reports the result. Because verify begins from the decision, he can describe what he is deciding about the supplier, and the component takes care of choosing the checks and ordering them.